**Agent teams in Claude Code**

Agent teams is a Claude Code feature for multi-agent collaboration. It arrived in Claude Code 2.1.32, released on February 5, 2026, as a research preview. The release note described the feature as token-intensive, and using it required this setting:

```
CLAUDE_CODE_EXPERIMENTAL_AGENT_TEAMS=1
```

Running `claude --version` shows which version of Claude Code is installed.